**Browser developer tools for MCP Apps in Claude**

Browser developer tools let a developer inspect a running MCP App, an app that Claude displays alongside a Model Context Protocol (MCP) tool call. Both Claude Desktop and the Claude iOS app support this kind of inspection. The tools are the starting point for debugging, because a rendering or loading failure usually leaves the tool call itself visible in the conversation. Seeing the call therefore doesn't confirm that the app loaded, and the developer tools show what is happening in the app's iframe.